doca-argp, one of the skills in the NVIDIA DOCA plugin on the Claude marketplace, is for hands-on work with the DOCA Arg Parser CLI. It applies both to a shipped sample and to a new app that uses DOCA. The skill covers adding, removing, and renaming flags, and it covers wiring up a sequence whose opening steps are:

```
doca_argp_init → register params → doca_argp_start
```